`report.html`, `state.json` and `trajectory/` join `**/traces/` in the `.gitignore` that `/claude-api build-eval` recommends when an eval of a Claude app is committed. The command belongs to the claude-api skill and builds evals for Claude-powered applications. All four lines share one job, which is to stop derived and bulk output from entering the commit.

```gitignore
**/traces/
report.html
state.json
trajectory/
```